**One unnamed `browser_toolset_20260801` entry per request**

`browser_toolset_20260801` may appear once in the `tools` array of a Messages API request, and the entry has no `name`:

```json
{ "type": "browser_toolset_20260801" }
```

The name `browser` is also off limits for other tools in that request. A `tool_choice` of type `tool` can't name `browser` or a member tool such as `screenshot`. A second entry, a `name` field, a clashing tool name, or that kind of `tool_choice` each leads to `invalid_request_error` from the Claude API.